`thinking.types.disabled` and `thinking.types.between_tools` are paired capabilities in the Claude Models API, one for each of these request settings:

```
thinking: {type: "disabled"}
thinking: {type: "between_tools"}
```

The first setting turns thinking off, and the second turns off up-front thinking. Under either capability, `supported: false` means that the model rejects the setting with a 400 error. Under either one, `supported: true` leaves room for other rejections, such as an effort level that the model doesn't allow together with that setting.